**Dev Containers: Rebuild Container**

**Dev Containers: Rebuild Container** is the VS Code command to run after the Claude Code Dev Container Feature, which installs Claude Code, has been added to `devcontainer.json`. Open the Command Palette with `Cmd+Shift+P` on Mac or `Ctrl+Shift+P` on Windows and Linux, then select the command. It is the VS Code route only. GitHub Codespaces, the Dev Containers CLI and other IDEs each have their own rebuild action, which you follow instead.